**An inconclusive run that looks like success**

A 200 response alone doesn't show that Claude Haiku 5.5 accepted invalid thinking. Suppose you changed `system`, sent the beta header `thinking-binding-controls-2026-08-01`, and left `prefix_mismatch_behavior` unset. If `input_transformations` has no entries, no block failed, and you should confirm that a Claude Haiku 5.5 thinking block is in the conversation. Acceptance shows up as `thinking_mismatch_allowed` entries in that array. Rejection shows up as a 400 error containing `bound to a different conversation`. These are the three outcomes of testing which prefix check case a request gets.